**What format does the grader in the Claude Cookbook RAG guide return? I want to parse it myself.**

It returns XML. In the Claude Cookbook guide "Retrieval augmented generation" (published July 2, 2024), the end-to-end evaluation has an LLM judge compare each Generated Answer from the RAG pipeline with a reference called the Correct Answer. The judge replies with a `<content>` element holding an `<explanation>` of its reasoning and an `<is_correct>` value of `true` or `false`:

```xml
<content>
<explanation>The Generated Answer is correct. ...</explanation>
<is_correct>true</is_correct>
</content>
```

The recorded run used Claude 3 Haiku to generate answers and Claude 3.5 Sonnet as the judge, so expect different absolute results when you re-run it on current models.